Kenji leads a security tooling team that fixes every Claude Code session to one Opus model through an environment variable. One afternoon a message was flagged, the session moved to another model for safety reasons, and the model it landed on was not the one he had fixed. He suspected a broken configuration.

The behavior matches a change in Claude Code 2.1.284 (September 28, 2026). It concerned sessions that pin an Opus model with `ANTHROPIC_DEFAULT_OPUS_MODEL` or `modelOverrides`. On the Anthropic API, the release had the API pick the model to switch to for each kind of flag, where previously the pinned model was used. The change covered safety-related model switches and was stated for the Anthropic API, so Kenji's variable needs no repair. He should expect the API's choice whenever such a switch occurs.